Three conditions must hold before Claude automates against a vendor's on-screen interface: no other route to the data exists, the need matters enough to pay for the upkeep, and the owner knows the setup will fail and about how often. The bar is high because any unannounced interface change breaks such an automation. Anthropic's Small Business plugin calls this option a screen-level workaround and places it last, after connectors, Zapier and scheduled exports, in its build-connector skill.